**Where does Claude put its temp files, and can a Claude Code hook see that path?**

Claude keeps temporary working files in the session's scratchpad directory, and hooks get the path in the `scratchpad_dir` field of their JSON input. The field requires Claude Code v2.1.257 or later. In a payload it looks like this:

```json
{
  "scratchpad_dir": "/tmp/claude-1000/.../scratchpad"
}
```

Check that the key exists before using it. Even on a recent enough version, `scratchpad_dir` is left out in two situations: when the session has no scratchpad, and when the temp directory is unavailable. A script that assumes the field is always there won't have a path to work with in those sessions.